An auction house has a .NET service in which Claude describes each lot. Cataloguers sometimes watch a description being written, while bulk imports only store the finished text. The developer wonders whether to loop over every stream and then ask it for the complete result as well.

The Claude API C# SDK offers two ways to consume a stream, and the need decides between them. For bulk imports, where only the finished `Message` matters (`parameters` is the `MessageCreateParams` request):

```csharp
var message = await client.Messages.CreateStreaming(parameters).Aggregate();
```

For cataloguers, where events must also be handled, an aggregator collects them during reading:

```csharp
var aggregator = new MessageContentAggregator();
await foreach (RawMessageStreamEvent streamEvent in client.Messages.CreateStreaming(parameters).CollectAsync(aggregator))
{
    // update the screen
}
Message message = aggregator.Message();
```

Looping and then calling `Aggregate()` on the same stream is the mistake to avoid. Each pass over a stream sends a new request, so combining the two calls the API twice.